Abacum is one of the plugins listed in the Claude marketplace, at claude.com/marketplace/plugins/abacum-ai. With it, users can ask Claude about their business and get answers straight from their Abacum data. The company behind the plugin describes its product as "the AI-native business planning platform," and the listing carries that description in Abacum's own words.